Customers of a landscaping-estimate app sometimes upgrade from a quick sketch to a full garden plan in the middle of a job. The developer worries that a small spending cap set at the start would lock those customers in, so he leans toward starting with no cap and adding one only if costs climb.

Claude Managed Agents (beta) works the other way around. A session's `budget`, a hard ceiling on what it consumes priced at public list rates, can be attached only at creation. If the session has one, that budget can be changed or removed later. If it was created without one, none can be added. He should therefore start every job with a cap, for example `budget={"type": "limit", "max_list_cost": {"amount": "125", "currency": "USD"}}` in Python for $1.25, and change or remove it when a customer upgrades.